A developer who isn't an administrator won't find a session under **Sessions** in the browser console of a self-hosted Claude Managed Agents server if that session was started with the server API key. Such sessions appear only to administrators. The console is one of two ways to watch a session and see its status. The other works in a terminal and takes the session ID, which starts with `sesn_`: `ant beta:sessions connect <session_id>`.